"Just give me the address to paste in," says a freelance programmer who is wiring live Zoom updates into a client's booking tool. He has searched for an hour for one link that any app could connect to, and he has found nothing that works.

He is looking for something that does not exist. The WebSockets troubleshooting guide in the partner-built Zoom plugin for Claude (in Anthropic's knowledge-work-plugins repository) states that Zoom WebSockets has no generic `wss://...` endpoint that works for everyone. The reason is that each connection is parameterized by two things: the event subscription, identified by its `subscriptionId`, and an access token.

His next step is to gather his own `subscriptionId` and a valid access token, because the connection is built from those values. For connection details, the guide points to the plugin's `connection.md` reference.